The host's campaign system carries out a campaign's send date and its spend. Accordingly, once a staged change from the Claude Commerce Agents merchant agent has been applied, Claude's instruction is to tell the operator where in that system the send now sits. This post-apply step is written in the `marketing-campaigns` skill of the anthropics/commerce-agents repository.